**Q: My understanding is that report-pack's HTML briefing is an extra, and I still get the chat summary and the workbook. Is that so, and how is it laid out?**

That's correct. The report-pack skill in Anthropic's Small Business plugin has Claude render the briefing as one HTML artifact in the house style from `../../shared/artifact-style.md`, in addition to the chat summary and workbook and never as a replacement. Headline metrics appear as stat tiles with their comparisons as context lines. The grouped report rows form a table with tabular-nums. The `business-pulse` context sits in its own panel below, where watch-list items carry status pills marked warn or critical. Any data sources that were down are named in one quiet footer line.